# Address books, agent statuses and assets compared in the Zoom Contact Center API

Three tags in the Zoom plugin's endpoint inventory for the Zoom Contact Center API (`contact-center.md`, in Anthropic's knowledge-work-plugins repository) share a pattern. A collection path accepts GET to list and POST to create. An item path, which ends in an ID, accepts GET to read, PATCH to update and DELETE to remove.

| Resource | Tag | Collection path | Item path suffix |
|---|---|---|---|
| Address books | Address Books | `/contact_center/address_books` | `/{addressBookId}` |
| System statuses | Agent Statuses | `/contact_center/system_statuses` | `/{statusId}` |
| Assets | Asset Library | `/contact_center/asset_library/assets` | `/{assetId}` |
| Asset categories | Asset Library | `/contact_center/asset_library/categories` | `/{categoryId}` |

**Agent Statuses** is the simplest of the three. Its 5 operations apply the pattern once, and its path says `system_statuses` even though the tag name refers to agents.

**Address Books** applies the pattern to the books themselves, with `listAddressBooks` and `createAddressBook` as the operation IDs on the collection path. The tag has 21 operations because it covers related resources too.

**Asset Library** has 12 operations. Ten come from applying the pattern to assets and again to categories. The remaining two fall outside it:

```
POST   /contact_center/asset_library/assets/{assetId}/duplicate
DELETE /contact_center/asset_library/assets/{assetId}/items
```

The first, `duplicateAnAsset`, copies an asset. The second, `Deleteassetitems`, deletes an asset's items, which is a separate operation from deleting the asset with DELETE on its item path.